**Q: New admin here. Do users of Claude Desktop on 3P get a heads-up before they run out of tokens, and can I change when it shows?**

They do, and the key is `inferenceTokenWarningPercent` ("Token limit warning", since version 4.29.0). It warns users once they have used that percent of their token limit. The value is an integer from 1 to 100, and it is 75 when unset. At 100, the only warning comes at the limit itself.

The key has no effect unless both `inferenceMaxTokensPerWindow` (the token cap) and `inferenceTokenWindowHours` (the window length) are set. Usage is counted each time Claude finishes a reply, so one long-running request can reach the limit before the warning appears.